A game studio runs on Google Cloud, and its engineer Yuki signs in with `gcloud`. She wants her playtest agent to keep notes across sessions and isn't sure which address to call.

On Google Cloud (Anthropic managed), she creates a memory store, a named container for agent memories, by posting to `claude.googleapis.com`. Her project and workspace ID both go in the URL path, with the location `global`:

```bash
curl https://claude.googleapis.com/v1/projects/$ANTHROPIC_GOOGLE_CLOUD_PROJECT/locations/global/workspaces/$ANTHROPIC_GOOGLE_CLOUD_WORKSPACE_ID/invoke/v1/memory_stores \
    -H 'Content-Type: application/json' \
    -H 'anthropic-version: 2026-10-21' \
    -H 'anthropic-beta: agent-memory-2026-07-22' \
    -H "Authorization: Bearer $(gcloud auth application-default print-access-token)" \
    -d '{
          "name": "x"
        }'
```

The bearer token comes from `gcloud auth application-default print-access-token`. Because the endpoint is in beta, the `anthropic-beta` header must hold `agent-memory-2026-07-22` or `managed-agents-2026-04-01`. Yuki replaces `"x"` with the name she wants for the store.